Before rolling a Claude Desktop configuration out to a fleet, an administrator can try it on the admin workstation. The button that saves it into that machine's Claude settings and restarts the app is **Apply Changes**, found in the in-app configuration window. Once the test succeeds, the administrator needs a file to push through a device management tool, in one of the offered formats, with the local settings left as they are. That second job belongs to **Export**.